A school's IT coordinator, Tomás, is writing a script so that a teacher's Monday reminder reaches colleagues in Zoom chat. He has set the work up around the teacher's user account, with no bot involved, and he wants to know which address the script should call.

The API reference in the team-chat skill of the Zoom plugin, a partner-built Claude plugin in Anthropic's knowledge-work-plugins repository, answers this. It describes the Zoom Team Chat API as the user-level API and gives this call for sending a message:

```
POST /v2/chat/users/me/messages
```

Since Tomás is working at the user level, this is his endpoint. The same file lists a separate Chatbot API as bot-level, with a different path. The plugin's reference does not spell out the request body, and it says to prefer Zoom's official REST reference for the authoritative schema, so Tomás looks up the fields there.